**The `javascript_exec` call I got from Claude's browser use tool contained only `document.title`. Is the code cut off?**

It's complete. `javascript_exec` is a member of the browser use tool (`browser_toolset_20260801` on the Claude API), and its `text` input is meant to be an expression, not a `return` statement. Your executor, the code that runs Claude's calls against your browser, evaluates `text` in the page's context, takes the value of the last expression, and sends that value back as text. For `document.title`, the result is the page title.

The member is optional and disabled by default, so your toolset entry must have switched it on through `configs`. The code runs with the page's full privileges, so use it only in sessions that hold no credentials.